`kling-2.1-standard` is the budget option in the QuickDesign skill's UGC video pipeline. The pipeline uses it instead of the default `seedance-2.0-r2v` for a simple loop on a tight budget that needs no voice and no product fidelity. It is cheaper, but it has no `@Image1` reference labels and no `audio_urls` audio reference, so the skill limits it to single segments.